A release manager has seen changes that drifted from what was planned even though individual reviews looked fine. He wants one last look that lines up the intention, the actual edits and the reviewers' comments, without that last look altering any files.

In the Abo Fles plugin, listed in the Claude marketplace, that role belongs to `abofles-approver`. Its side, or role, is Approve, and it belongs to the Fable workflow. The agent is the final check before the receipt, the account of real tokens and dollars that ends each task. It compares the plan against the diff and against the Verify and reviewer replies. The agent is read-only, which meets the manager's condition about leaving files alone, and it returns PASS or FAIL with evidence.